**Q: Is there a way to stop context editing from clearing the output of one particular tool? On Claude Opus 5.6 my agent loses search results it still needs.**

Yes. List that tool in the `exclude_tools` option of context editing, which is a beta feature.

The likely cause is a difference between model generations. Claude 5.5 and earlier models receive a warning before context editing clears tool results, but Claude Opus 5.6 receives none. First check whether your agent saves the results it depends on in time, for example with the memory tool. If it doesn't, put the names of the tools that return those results, such as your search tool, in `exclude_tools`.